**Q: I assume that even the automatic and Claude review modes in openshell-policy can't approve something beyond the ceiling. Is that so?**

Your assumption holds: no mode lets anything past the ceiling. In the `openshell-policy` quickstart in anthropics/claude-quickstarts, the ceiling is the signed file that caps an agent's network access in NVIDIA OpenShell, and `review.mode` can be `manual`, `auto-within-ceiling` or `claude`.

In all three, a proposed rule outside the ceiling is rejected. A proposal that the prover cannot decide is left for a person. So is one that reaches a host and port listed in the profile's `revoked.txt`, the file of destinations whose access was taken back.